A moving company sends quote follow-ups as plain-text email, where asterisks and pound signs show up as clutter. Its developer's prompt says "Do not use markdown in your response," and the team wants a more dependable way to get ordinary paragraphs.

With current Claude models, including Claude 4.6 and later, telling Claude what to do steers formatting more effectively than telling it what not to do. Replace the ban on Markdown, the symbol-based markup for headings, bold and lists, with a description of the desired shape. In the Python SDK:

```python
import anthropic

client = anthropic.Anthropic()

message = client.messages.create(
    model="claude-opus-5-6",
    max_tokens=1024,
    system="Your response should be composed of smoothly flowing prose paragraphs.",
    messages=[
        {"role": "user", "content": "Write a follow-up email about our two-bedroom move quote."}
    ],
)

print(message.content)
```

Here `claude-opus-5-6` is the model ID for Claude Opus 5.6.